**I built a data story with the Zebra BI plugin in Claude and my manager wants it outside the chat. Am I stuck with PDF?**

No, PDF is only one of the options. According to its Claude marketplace listing, the Zebra BI plugin lets you export a data story in these forms:

- a PDF
- a shareable artifact page
- a PowerPoint file with live Zebra BI visuals
- an Excel file with live Zebra BI visuals

If your manager works in PowerPoint or Excel, those two file types are the ones the listing describes as carrying live Zebra BI visuals. The artifact page is the format described as shareable.